**Blocking custom tool calls in Claude Managed Agents**

A blocking call is a custom tool call that holds up a Claude Managed Agents session. Custom tools are executed by your application, which receives each call as an `agent.custom_tool_use` event and answers allowed calls with `user.custom_tool_result`. The session continues once every blocking call is resolved, so resolving only some of them does not resume it. Async tools are the exception: with them, the session can stay `running` in the meantime.